Betty Woods, Scaled Success Lead for Global Programs at Miro, automated her team's project tracking with a scheduled task in Claude Cowork. It runs every Friday morning, pulls the week's context from her Slack DMs, emails, calendar and chat sessions, and suggests updates for a Miro table. Woods spends a few minutes reviewing the suggestions, and Cowork then pushes the updates directly to the board. She told Anthropic that she could automate this because Cowork integrates directly with Miro.